# Troubleshooting: a Claude Console action is unavailable

When a teammate cannot do something in the Claude Console, check their role first. Each role carries its own permissions, and the symptoms below match the limits of particular organization roles.

**"I can't see API keys, usage logs, or billing details."**
This is expected for the User role, which is limited to using the playground and viewing MCP (Model Context Protocol) tunnels.

**"I can manage keys, but I can't view session traces or download files."**
The person may be a Limited Developer. Viewing session traces and downloading files are the two permissions that the Developer role has beyond those of Limited Developer, so moving to Developer supplies both.

**"I handle our payments and can't get into the Claude Code workspace."**
The Billing role cannot access the organization's Claude Code workspace. What it does allow is managing billing details, viewing usage and cost data, using the playground, and viewing MCP tunnels.

**"The MCP tunnels are visible to me, but I can't create one."**
Seeing tunnels and making them are separate permissions. User, Claude Code User, Limited Developer, Developer, and Billing can all view MCP tunnels. Creating one belongs to the Admin role, so ask an Admin to do it.

**"I need to send an event to a session."**
Sending events to sessions is a permission listed for the Admin role, and it applies to active sessions, meaning those that have not been archived. If an Admin is having trouble, confirm that the session is still active.